**Does the system prompt need any changes for tool search?**

*I set `defer_loading: true` on most tools and added the search tool. Nothing else to do in the prompt, right?*

One addition is recommended: a system prompt section that describes the categories of tools available. On the Claude API, the tool search tool keeps deferred definitions out of the context window until Claude searches for them, and a short category list tells Claude what the catalog covers. An example line:

```text
You can search for tools to interact with Slack, GitHub, and Jira.
```

Swap in the services or areas that your own catalog spans. This section describes categories, while the full definitions stay in the `tools` array. It works alongside the other optimizations, such as clear tool names and descriptions that use your users' keywords.